The input checklist for Task 4 (Chart Generation) of the initiating-coverage skill, in Anthropic's anthropics/financial-services repository, checks the Task 1 company research before any charting begins. It confirms that the research documents company history and milestones (charts 05, 06), describes the management team and org structure (chart 07), details the product portfolio (08), analyzes customer segmentation (09), maps the competitive landscape (16, 17, 18) and completes TAM sizing (15), where TAM is the total addressable market.